**Requests that read an earlier cached prefix in Claude Code**

Several Claude Code requests can reuse a prefix, the opening part of a request, that was cached earlier. Picking a subagent back up is one: the cache warmed during its original run is readable by the resumed run's first request. Summarizing the conversation during compaction is another, as that call shares the prefix. A third is copying a session, where the isolation instruction goes last, as a message after the copied conversation, leaving the original cache whole. The command for making such a copy is `/fork`.